**I learned that Claude throws away its thinking after each turn. Is that still true, and for which models isn't it?**

That belief doesn't hold for most current models. On the Claude API, if you send thinking blocks (the model's reasoning from previous responses) back in the conversation, the following models retain the blocks from all earlier turns by default:

- **Fable:** Claude Fable 5.2, 5.1 and 5
- **Mythos:** Claude Mythos 5.2, 5.1, 5 and Claude Mythos Preview
- **Opus:** Claude Opus 5.6, 5.5, 5, 4.8, 4.7, 4.6 and 4.5
- **Sonnet:** Claude Sonnet 5.6, 5.5, 5 and 4.6
- **Haiku:** Claude Haiku 5.5

The behavior you remember belongs to models such as Claude Haiku 4.5, which keeps only the turn in progress.